Claude Code deep links (`claude-cli://` URLs) turn one click into a Claude Code session in the right repository with the right prompt. Typical placements include an incident runbook step that opens the affected service's repo with a diagnostic prompt, a monitoring alert or dashboard that links to an investigation prompt for a specific metric, and a CI failure notification that pre-fills the failing job's name. Whatever platform displays the link must allow custom URL schemes.